**Two laptops, one command, different screens**

At a game studio, Piotr watches a colleague open a menu in Claude Code for creating and deleting helper agents. He types the same command, `/agents`, on his own machine and gets only a short message.

The version explains the difference. On Claude Code v2.1.197 and earlier, `/agents` opens an interactive wizard for subagents, the specialized assistants that Claude delegates tasks to. Its **Running** tab lists live subagents, and its **Library** tab lets you create, edit and delete them. On later versions, such as Piotr's, `/agents` prints a reminder to ask Claude or to edit `.claude/agents/` and `~/.claude/agents/` directly.

Nothing is broken on his laptop. To add or change a subagent, Piotr describes what he wants to Claude, or opens the Markdown files in one of those two directories himself.